With a $5 limit set on each run of a grant-application drafting agent, a nonprofit's developer wants to see how fast a long run is using it up, and has been noting cost figures on paper every few minutes.

Claude Managed Agents, in beta on the Claude API and Claude Platform on AWS, shows this in the Claude Console. A Developer or Admin opens the session in the session viewer and turns to the Inspector, a resizable side panel with five tabs: Session, Events, Tools, Resources, and Threads. The Session tab holds the session's details and metadata and its cumulative cost over time. When the session has a budget, meaning a spend limit, the tab also shows spend against it. A budget's amount is in cents, so "500" is $5.